The CA (certificate authority) created for a Claude Enterprise MCP tunnel's "Your own CA" option is valid for 1825 days, which is 5 years. Its replacement can't wait for the final day of that period. You replace your own CA while more than 90 days remain before it expires, so count the deadline back from the expiry date.